Claude for Excel, Claude for PowerPoint, Claude for Word, and Claude for Outlook are add-ins that admins deploy using Microsoft's tools. According to Anthropic, the add-ins come from Microsoft AppSource, and an admin carries out the deployment through the Microsoft admin center.